Priya is building a tutoring app on Claude Platform. She wants a record in Anthropic's API for each learner, one she can add at sign-up, look up later and edit. Her prototype does this with three hand-written HTTP helpers, each parsing its own JSON.

The Anthropic Python SDK covers these calls with the `client.user_profiles` resource, where `client` is the SDK's client object. `create(**params)` makes a user profile through POST /v1/user_profiles. `retrieve(user_profile_id)` fetches one through GET /v1/user_profiles/{user_profile_id}. `update(user_profile_id, **params)` changes one, and it uses POST, sent to /v1/user_profiles/{user_profile_id}.

```python
# create_params and update_params hold each request's parameters
created = client.user_profiles.create(**create_params)
fetched = client.user_profiles.retrieve(user_profile_id)
changed = client.user_profiles.update(user_profile_id, **update_params)
```

All three methods return a `UserProfile`, so Priya can replace her three parsers with code that handles a single type.